`fallback-credit-2026-06-01`, `server-side-fallback-2026-07-01` and `server-side-fallback-2026-06-01` make a Claude API refusal return the fallback credit token fields, but they stop there. None of the three enables the object form or the outcome, meaning the `usage.fallback_credit` object that reports how a redemption went. The fourth fallback beta, `fallback-credit-2026-07-01`, provides the token fields along with both of those. Fallback credit is a beta feature.